The vault archive endpoint in Claude Managed Agents (beta) retires a vault, which is an end user's collection of stored credentials, together with its contents:

```
POST /v1/vaults/{id}/archive
```

Here `{id}` is the vault's ID. The operation cascades, so each credential in the vault is archived too and no separate call per credential is required. Secret values are purged as part of archiving. The records themselves stay in place and remain available for auditing.